**Can the Infor connector in Claude for Manufacturing write to Infor, or only read?**

The connector is for looking up records. With the Infor connector in Claude for Manufacturing, buyers and planners can check purchase orders and stock before they act, because Claude looks them up in Infor.

Making changes in Infor from Claude is the job of a separate plugin from Infor itself. Anthropic's announcement of November 12, 2026 said that Infor, which makes core software for manufacturers, was also releasing that plugin. So lookups come from the connector inside Anthropic's plugin, and changes come from Infor's own.